In full, a `span.outcome_evaluation_end` event from Claude Managed Agents (beta) looks like the example below. It is emitted when the grader finishes scoring one iteration of an outcome, a task judged against a rubric.

```json
{
  "type": "span.outcome_evaluation_end",
  "id": "sevt_01jkl...",
  "outcome_evaluation_start_id": "sevt_01def...",
  "outcome_id": "outc_01a...",
  "result": "satisfied",
  "explanation": "All 12 criteria met: ...",
  "iteration": 0,
  "usage": { "input_tokens": 2400, "output_tokens": 350, "cache_creation_input_tokens": 0, "cache_read_input_tokens": 1800 },
  "processed_at": "2026-03-25T14:03:00Z"
}
```

`result` drives the next step and `iteration` is 0-indexed. `outcome_evaluation_start_id` is an empty string if the outcome was interrupted before evaluation started.